Zero data retention (ZDR) is available with progress updates, the beta feature that shows Claude's short notes between tool calls. The applicable endpoint is `/v1/messages` used with `thinking`, which is the Messages API request where `thinking.display` is set to `"updates"`. Eligibility comes with one condition: restrictions apply to Covered Models, so check whether the model that you call falls in that group.